Lena is building both ends of a lab-automation system on the Model Context Protocol (MCP). Several instrument runs can be in flight at once, and she currently keeps no record of which update identifiers belong to running jobs. Her client cannot tell which run an incoming update describes, and her server is unsure which jobs it may still report on.

The identifiers are progress tokens, the `progressToken` values a client puts in a request's `params._meta`. MCP specification version 2026-07-28 says that clients and servers SHOULD track active progress tokens. On the client, such a record helps keep tokens unique across all active requests, which is mandatory, and links each `notifications/progress` message to its run. On the server, it helps meet the requirement that notifications reference only tokens from active requests with in-progress operations. Lena can add a token when its request starts and drop it at completion.